A test script for a real estate listing writer sleeps for a fixed time after starting the local agent server, and its author can't tell whether the server is usable yet.

A self-hosted Claude Managed Agents server has a readiness endpoint for this. With the Docker Compose development stack, she calls it on port 8400 of the Docker host:

```bash
curl -s http://127.0.0.1:8400/cma-server/readyz
```

A ready server answers with `"status":"ready"`, so her script can wait for that value instead of a timer. Right after start, the answer can be `"status":"degraded"` for a few seconds while the server's first checks run, and the script should try again. If the status stays `degraded`, or the answer is `"status":"not_ready"`, it is time to troubleshoot.